A helpline coordinator submits one complaint to an AI tool twice and gets two different urgency ratings. He asks whether other teams have seen this and what they changed. The CARM team at Prosper Global did see it during testing. CARM is the humanitarian organization's Community Accountability Reporting Mechanism, and the team was piloting Claude to propose severity grades for community feedback. It initially found that Claude sometimes changed its grade when the same case was run again. The team responded by refining the grading definitions and the guidance that it provided to Claude. After that revision, the system produced more consistent and accurate classifications. In CARM's test flow, a trained staff member still reviews every proposed grade and confirms or adjusts it.